**Timeline: December 2026 changes for admins of Claude Desktop on third-party (3P)**

Claude Desktop on third-party (3P) runs Claude through a provider that the organization selects. These entries come from Anthropic's changelog.

**December 4.** From this date, headers that admins set for managed connectors are sent only to each connector's own address. Connectors are what let Claude work in other apps. A sign-in page that sits at a different address and needs those headers has to be moved to the connector's address or exempted at the organization's gateway so that sign-in keeps working.

**December 7–11.** Among the week's releases were two controls that turn something off:

- Admins gained a way to block "Always allow" for changes in other apps. That choice lets Claude act in a connected app without asking. In chats and Cowork, admins can keep people from picking it for actions that could change something.
- Live artifacts, the interactive pages Claude saves on people's computers, became something admins can turn off. With them off, Claude is stopped from making them.

**December 12.** Anthropic published the post "Also shipped this week: December 7–11". It announced new admin controls for Claude Code and Claude Desktop on 3P, and it reported that developers could pick up where they left off in Claude Code. The same post carried the advice about the December 4 header change.